**Blocking folder-installed extensions and Developer Mode**

Administrators who needed to stop people from installing Claude Desktop extensions out of a folder, and to switch Developer Mode off, were given a single setting for both on 2026-10-13. It works on third-party (3P) deployments and on standard ones alike. The key, introduced in version 2.37337.1, is `developerModeEnabled`.